**What `GET /v1/sessions/{session_id}` adds to a claimed work item**

`GET /v1/sessions/{session_id}` fetches a Claude Managed Agents (beta) session, and the result includes its `metadata` field. For self-hosted sandboxes, this fills a gap. A work item, the unit claimed from an environment's work queue, supplies the session ID without the session's metadata. A spawn script or `--on-work` handler that needs file references, such as an S3 path or commit SHA, has to make this call to see them. In C# and Go, the field to read is `Metadata`.